**Four terms a Go developer meets in the Claude Files API**

*File ID (`file_id`).* This is the handle by which later Claude API message requests refer to an uploaded file. A Go program gets one by calling `client.Files.Upload(ctx, anthropic.FileUploadParams{...})` and reading the `ID` field of the metadata that comes back.

*`anthropic.File()`.* Uploads travel in multipart encoding, and this Go SDK helper attaches the filename and content type for it. Its three arguments are the reader, the filename and the content type, in that order:

```go
f, err := os.Open("./upload_me.txt")
if err != nil {
    log.Fatal(err)
}
defer f.Close()

meta, err := client.Files.Upload(ctx, anthropic.FileUploadParams{
    File: anthropic.File(f, "upload_me.txt", "text/plain"),
})
if err != nil {
    log.Fatal(err)
}
fmt.Println(meta.ID) // the file_id
```

A PDF would be wrapped as `anthropic.File(report, "report.pdf", "application/pdf")`.

*`ExpiresAt`.* The upload metadata carries this field as a `time.Time`. It reports when the file expires. The upload above sets no expiry, so `meta.ExpiresAt` holds the zero `time.Time`, which means "no expiry" and should not be read as a date in the past.

*`files-api-2025-04-14`.* This string is the header that the Files API used while it was in beta. The API has left beta, and older Go code that sends the header can be moved to `client.Files` with no beta header, which needs SDK 1.65.0 or later. The header changes what comes back: a request that still sends it receives the expiry time only for files that were given an expiry.